**Claude waits for @-mentions although the API shows no mode**

Consider a Slack channel whose JSON shows no saved mode, yet where Claude replies when someone @-mentions it rather than replying on its own. One explanation is that a person selected `mention_only` in Slack and the selection was not stored, as can happen ahead of the channel's setup. An unstored selection still governs Claude, and a subsequent read can show it instead of `null`. The field is `reply_mode` in the beta Claude Tag API, available to Claude Enterprise organizations only.